**Hostname-based routing in the MCP tunnel proxy**

The MCP tunnel proxy (Claude Platform, research preview) picks an entry from `routes` using the hostname alone. Path and query string play no part in the match and are forwarded unchanged to the upstream MCP server, the server that the route points to. An upstream URL may not include a path of its own. This entry is rejected at config load:

```yaml
routes:
  wiki: http://10.0.0.5:8080/mcp
```

The error reads `invalid upstream (must be scheme://host:port)`.